A systems administrator, Gareth, can't work out why one editor's year-old conversations outlived a 30-day expiry. The editor says that she only flips integrations on and off and sometimes retitles things.

In Claude Desktop on third-party (3P), those actions explain it on versions earlier than 6.28899.2, which keep an idle chat or task for one more period afterward. From Claude Desktop 3.1623.0 until 6.28899.2, turning a connector or tool on or off can keep all of that user's idle chats and tasks. Renaming or pinning a chat or task without sending a message affects only that chat or task.

Claude Desktop 6.28899.2 and later don't count these actions as activity for `chatSessionRetentionDays` or `taskSessionRetentionDays`. Once the editor's device updates, the app can delete those sessions shortly after its first start, without notice or recovery, so Gareth should arrange any exceptions beforehand.